Priya builds an internal dashboard in VS Code and already chats with Claude there. She keeps hitting three walls: Claude can't reach her team's database, she wants more features than come built in, and she describes browser behavior to Claude by hand.

The Claude Code VS Code extension has a route for each wall, and all three start in the prompt box at the bottom of the chat panel. Model Context Protocol (MCP) servers connect Claude to other services such as external tools, databases, and APIs; Priya types `/mcp` to add one. Plugins add features, and typing `/plugins` opens the dialog for installing them. Claude can also use her Chrome browser: once she has checked the Claude in Chrome prerequisites, she types `@browser` followed by the task she wants done.